**Server certificate renewal when you are the issuer**

Server certificate renewal for a Claude Enterprise MCP tunnel on several Docker Compose hosts depends on who issues the certificate. If you issue it yourself, renew your server certificate on each host. That differs from a certificate issued by the setup component, which the first host alone renews, about every 60 days, and which is then copied to the added hosts.